Administrators can set or clear a default model for a whole organization or for one role. Such a change is reported by `GET /v1/compliance/activities` in the Claude Compliance API as an `org_model_default_updated` activity. Read `action` first. With `"set"`, the optional `default_model` field gives the model that became the default. The value `"cleared"` means that the default model was cleared, and `"unspecified"` is the third possible value.